# Troubleshooting: users get no reply while a Claude API async tool runs

These entries apply to applications that use async tools on a model that supports them. A wait call is Claude's call to the wait tool (`wait_20261101`), and holding it means delaying the answer. A late result is output sent for an async call after its first result.

**The user typed a message and nothing happened until the timer expired.** The application kept holding the wait call. Stop holding as soon as the user's message arrives. Answer the wait call, add any late results, and place the user's text last in that same message.

**It is unclear what the wait answer should say.** Use `A result arrived.` when the message carries a late result, whether running or final. Without one, use `No news. The wait ended after {seconds} seconds.` if a call is left running, or `No call is running.` if none is. `{seconds}` is the whole seconds held, `0` if not held. The API doesn't check this wording. When the user has written and a call stays running, Anthropic recommends appending a space and this text to the answer's `content`:

```text
If a message from the user follows that you have not answered and it needs a tool call, make that call now. Otherwise write your reply in a response with no call, even if you can only say that the work is still running. Do not call wait in that response.
```

**The message arrived while Claude was calling other tools, and the reply never showed up.** No wait call existed to carry the text above, and in that case Claude's reply often doesn't reach the application. If the message can wait, keep it until Claude calls only `wait` or ends its turn.

**Text before a `wait` call is missing.** Claude's text ahead of a `wait` call doesn't always arrive as a `text` block.